**I expected my Claude-made Home Screen widget to be live, but the data lags, especially overnight. How often does it refresh?**

It isn't live, because iOS decides when a widget loads new data. For a custom Claude widget that you look at often on your iPhone or iPad, expect new data every 15 to 60 minutes. The wait may be longer at certain times of day, for example at night, so the overnight lag you're seeing fits the normal behavior. Custom widgets in Claude for iOS are a beta feature on the Pro, Max, and Ultra plans.